Preparing a conference panel on the future of programming, a moderator wants one practitioner's view of what might come after fully unattended agent work. Sesh Nalla, VP of engineering at Datadog, offered one while discussing Temper, Datadog's kernel that verifies agent-written specifications before running them. A "dark factory" is a software process where agents keep working without humans on the virtual factory floor, and Nalla suggested it may not be the last stop.

"If agents can build software autonomously inside factories with this kind of discipline, maybe we don't need to stop at dark factories," he said. "Software built this way starts to feel like an organism we can grow, cultivate, and evolve through feedback, selection, and adaptation."

When quoting him, the moderator should keep the "if" and the "maybe." The idea is a suggestion, conditional on autonomous agents working with Temper's kind of discipline.